Nadia started Claude Code on a backlog of labeled issues a while ago. Now her manager asks how long it has been at it, how many tokens it has used and what is still open, and she would rather not scroll back through the transcript.

Her session has an active `/goal`, a completion condition that an evaluator model checks after each turn. Running the command with no arguments shows its current state:

```text
/goal
```

For an active goal, the status lists:

* The condition
* How long it has been running
* How many turns have been evaluated
* The current token spend
* The evaluator's most recent reason

If Nadia had checked right after setting the goal, two items would have been missing. The turn count and the most recent reason appear only after the first evaluation has run.